An engineer on a language-learning app is preparing to retire an old Slack channel that Terraform manages for Claude. He knows the channel has a safeguard against deletion, and he types the switch for it next to `enabled`, among the channel's settings.

The switch belongs one level up. In Anthropic's Terraform provider, `deletion_protection = false` goes on the channel resource itself, outside `settings`:

```hcl
resource "anthropic_beta_claude_tag_slack_channel" "old_course" {
  slack = {
    workspace_id = "T01ABCD2EFG"
    channel_id   = "C0123456789"
  }

  deletion_protection = false

  settings = {
    enabled = false
  }
}
```

He runs `terraform apply` with the block still in place, which is the first of two applies for removing a channel from Claude Tag. The example also turns Claude off, since the Claude Tag API (beta, Claude Enterprise organizations only) usually refuses a removal while Claude is on. The second apply follows once the block is deleted.